**Claude apps gateway: a FIPS warning at startup**

*Q: Our Claude apps gateway forwards to Amazon Bedrock, and the environment has `AWS_USE_FIPS_ENDPOINT=true`. After updating we get a warning on startup. What triggers it?*

A: Two conditions together trigger it. The Claude Code 2.1.359 release (January 5, 2027) added a Claude apps gateway startup warning for when this variable is set:

```bash
AWS_USE_FIPS_ENDPOINT=true
```

and an Amazon Bedrock upstream (a Bedrock backend that the gateway sends requests to) has no `base_url`. The warning concerns the combination of the two, and it appears when the gateway starts. Go through the Bedrock upstreams in your gateway configuration and find the one that lacks a `base_url`.